**What files does `/summarize` write in the research-agent demo?**

Two text files, both in `files/reports/`. The `/summarize` slash command, part of the research-agent demo in Anthropic's anthropics/claude-agent-sdk-demos repository, tells Claude to create:

1. `files/reports/executive_summary_[timestamp].txt`, a 1-page summary
2. `files/reports/detailed_findings_[timestamp].txt`, the full analysis

Each name carries a `[timestamp]` placeholder. Both files have the `.txt` extension, unlike the final report of the demo's main research flow, which the Report Writer creates as a PDF in the same `files/reports/` directory. The content of the two files comes from the research notes in `files/research_notes/`, which the command has Claude read first.